# Postmortem: the overnight research agent

**System.** A Python agent calls Claude Opus 5.6 on the Claude API with Resumable Messages, a beta feature (header `resumption-2026-10-08`) in which a long assistant turn pauses, returns a resumption token and continues in a later request.

**Fault 1: a crash on finished turns.** The agent read `stop_details.resumption` from every response. Stops such as `end_turn` and `tool_use` come with no `resumption` field, so the lookup failed on ordinary, successful responses. With the Python SDK, the agent now checks the type of stop first:

```python
def next_token(response):
    resumption = None
    if details := response.stop_details:
        match details.type:
            case "max_tokens" | "server_timeout" | "pause_turn":
                resumption = details.resumption
    if resumption and resumption.type == "available":
        return resumption.token
    return None
```

**Fault 2: an expensive turn.** One job kept resuming for as long as tokens kept arriving. Nothing capped it, although a single turn can pause many times, and each resuming request counts the output produced so far as input. The loop now has two exits: `next_token` returns `None`, or the agent reaches a request limit that we chose.

**Fault 3: tools run without a check.** The dispatcher executed any `tool_use` block that it found in the last response. Two kinds of response must never have their tool calls run: one whose `stop_reason` is `refusal`, and one with the rare `schema_enforcement_failed`. The second kind is also discarded. The dispatcher now screens for both before it executes anything.

**Follow-up.** Requests that use a strict tool or an output format pause at fewer points, so they can stop with no token. The agent's jobs of that kind need a path that doesn't depend on resuming.